# Handoff checklist for the team that runs your identity provider

Before a workload can authenticate to the Claude API through Workload Identity Federation (WIF), the identity provider has to issue a JWT that Anthropic will verify. That JWT travels in the `assertion` field of `POST /v1/oauth/token`. Ask the provider's owners to confirm each item.

- [ ] **Size.** The JWT is at most 16 KiB.
- [ ] **Signature.** The algorithm is asymmetric, from the RSA or ECDSA families: ES256, ES384, ES512, RS256, RS384, RS512, PS256, PS384 or PS512. Anthropic refuses the HMAC algorithms (`HS256`, `HS384`, `HS512`) and `none`.
- [ ] **Key ID.** The header includes a `kid`, and that value matches a key in the issuer's JSON Web Key Set (JWKS). A token with no `kid` is rejected.
- [ ] **Required claims.** `sub`, `iat` and `exp` are all present. `iat` is not in the future, and `exp` is.
- [ ] **Clocks.** Anthropic allows 30 seconds of leeway on `exp`, `nbf` and `iat`, so the provider's clock should not depend on more than that.
- [ ] **Lifetime.** `exp` minus `iat` stays within the maximum configured for the issuer. The default maximum is 1 hour. If the provider issues longer tokens, either shorten them or change that issuer's maximum in the Claude Console.
- [ ] **Reuse.** Find out whether tokens carry a `jti` claim. If they do, each one can be exchanged only once for each issuer, and a second exchange with the same `jti` is rejected as a replay. The issuer's `check_jti` field controls this check and is enabled by default. Tokens without `jti` are not subject to it.

When `jti` is present and the check is on, the workload needs a JWT with a new `jti` for every exchange.